**Why `rm -rf build` can be flagged when it names no drive**

Nothing in `rm -rf build` mentions a drive, but where you run it matters to Claude Code. A relative path is resolved against the working directory, so in a session working in `/Volumes/USB` the command is understood as deleting `/Volumes/USB/build`. That location is one of the mounted drive path shapes Claude Code watches on macOS, Linux and WSL for recursive `rm` commands. As a result the removal triggers the mounted drive prompt, just as it would with the absolute path typed out.